**Clear losers after the quick first pass**

A clear loser is the only kind of configuration (Claude model, effort and thinking combination) dropped after the quick first pass, the subset run of a measured latency search on an eval. It is either under the quality bar by more than the margin set in advance, or slower than another configuration by more than the noise with no better quality and no lower cost. Noise is the gap between two runs of the current setup. A configuration above the cost limit by more than the noise is marked "above your cost limit" and gets no full pass.